For PowerPoint work, a Claude Managed Agents agent can draw on a skill Anthropic has already built, and Excel, Word and PDF tasks have pre-built skills too. Each is referenced by a short name: `"pptx"`, `"xlsx"`, `"docx"` or `"pdf"`. In the `skills` array given to `client.beta.agents.create` (beta), that name fills `skill_id`, and the marker telling the platform it is a pre-built skill is `type: "anthropic"`. A TypeScript entry looks like this:

```ts
skills: [{ type: "anthropic", skill_id: "pptx" }],
```